**Two similar cards about one setting**

Felix manages app configuration for a retail company with two offices. Users in the first forward him "Ask your admin to change sshTransport from builtin to system-openssh". Users in the second send "Ask your admin to correct the sshTransport setting".

Both are Claude Desktop cards for SSH remote sessions in which the built-in SSH client made the connection but the host needs the device's OpenSSH client. The titles give different reasons for using the built-in client:

| Card asks to | Cause |
| - | - |
| change `sshTransport` from `builtin` to `system-openssh` | The configuration sets `sshTransport` to `builtin` |
| correct the `sshTransport` setting | The app can't read the value, for example because of a misspelling |

For the first office, Felix changes the value to `system-openssh`. For the second, he inspects the configured value and corrects it.